The checkpoint prompt for Claude Fable 5 limits pauses in long-running workflows to the moments when the user is really needed. It names three such moments and says what to do when one arrives:

```text
Pause for the user only when the work genuinely requires them: a destructive or irreversible action, a real scope change, or input that only they can provide. If you hit one of these, ask and end the turn, rather than ending on a promise.
```

No longer catalog of cases is necessary.